**When a tool name, prompt name or resource URI is not header-safe (MCP)**

A Model Context Protocol (MCP) tool or prompt can have a name with characters that are unsafe in an HTTP header, because keeping names header-safe is only a SHOULD-level constraint. A resource URI can fall outside the safe set as well. Clients on the Streamable HTTP transport (protocol version 2026-07-28) handle this by Base64-encoding the UTF-8 representation and wrapping it in the sentinel markers `=?base64?` and `?=`, the same rule used for `Mcp-Param-{Name}` values. The header that receives the encoded name or URI is `Mcp-Name`, sent as `Mcp-Name: =?base64?{Base64EncodedValue}?=`.